**Reaching for a first element that isn't there**

Code that grabs the first item of a Claude API answer assumes that there is one. That assumption breaks when the request is declined before any output is produced, because the 200 response then holds no items at all. The repair is a matter of order: decide whether the request was refused, and only then look at the output. In field terms, compare `stop_reason` with `refusal` ahead of any access to the `content` array.